Deactivation in the directory carries over to Claude for Government: the user's linked account is deactivated and its seat is released, unless provisioning refuses the deactivation. Reactivation in the directory carries over as well, provided a seat is free for the user. If the account stays deactivated, the fix is to free a seat for them, then deactivate and reactivate them in the directory.